The route-to-action mapping of Claude Platform on AWS pairs each available API route with an IAM action in the `aws-external-anthropic` namespace. For example, `POST /v1/messages` maps to `CreateInference`. The mapping also defines what the platform offers: a public Claude API route with no entry in it is not available on Claude Platform on AWS, and the gateway denies it.